**Is there a way for our compliance reviewers to pull what people did in Cowork or Claude Code?**

Yes, provided you are a Claude Enterprise organization. The Compliance API has session endpoints that list the sessions your users run in Claude apps and agents, Claude Cowork and Claude Code among them, and that let you retrieve the transcript of each one. They are intended for compliance reviewers and support two kinds of work: exports for eDiscovery (electronic discovery) and enforcement of data loss prevention (DLP). The endpoints are offered only to Claude Enterprise organizations, so other organizations cannot use them. Coverage of some products is still in beta; Cowork and Claude Code coverage is stable.